`ANTHROPIC_CONFIG_DIR` names the directory under which `ant auth login`, the OAuth sign-in command of the Anthropic CLI, stores its profiles. The default is `~/.config/anthropic/` on Linux and macOS and `%APPDATA%\Anthropic` on Windows. Each profile occupies two files inside that directory: `configs/<profile>.json` holds its settings, and `credentials/<profile>.json` holds its tokens.